**A conversation while planning a code-change agent**

Two developers are designing an agent on Claude Managed Agents (beta) that modifies an inventory service. The lead agent coordinates a multiagent session, in which each delegate runs in its own thread on a shared filesystem.

**Priya:** Our roster is just `{"type": "self"}`. Is that enough for reviewing and testing too?

**Tom:** Those are different skills, so this is the stage where you add specialists. A reviewer and a test writer each become an agent with their own model, a narrow `system` prompt and only the necessary tools. You roster them by ID beside `self`. In Python, with `reviewer` and `test_writer` already created:

```python
"predefined_agents": [reviewer.id, test_writer.id, {"type": "self"}]
```

**Priya:** I want more than one review of the change. Should I create `reviewer_a` and `reviewer_b`?

**Tom:** No. The lead can spawn one rostered agent many times. It sends an identical brief to several read-only reviewer threads, and each makes an independent pass.

**Priya:** Who edits the service code?

**Tom:** The lead makes the change. The test writer gets a self-contained brief. Afterwards the lead de-duplicates the findings, checks every one against the code, and keeps both the fix and the summary.

**Priya:** What should go in each `description`?

**Tom:** The role, then how to use the agent. The research pattern shows it well. Its worker is a "Fast, low-cost, read-only researcher" that should be given one well-scoped question. Its lead "Plans and synthesizes research", with a note that a copy can be spawned to own one large sub-analysis. For our reviewer, we can name the bugs it looks for and say that several may be spawned on the same change.